The skill listing is the set of skill names and descriptions that Claude Code loads into context so Claude knows which skills exist. It has a character budget that scales at 1% of the model's context window. Every skill name always stays in the listing. When the listing overflows its budget, Claude Code drops descriptions, beginning with the skills you invoke least. A dropped description removes the keywords Claude needs to match your request to that skill.